**`httpx2.Client` and related types as inputs to `anthropic` 1.x**

`httpx2.Client` and `httpx2.AsyncClient` are the whole-client types that the `anthropic` Python SDK 1.x takes as `http_client=`. Giving it a client from the old `httpx` package raises `TypeError` at construction. The same origin rule covers smaller objects: `Timeout`, `Limits`, and the transports `HTTPTransport`, `AsyncHTTPTransport` and `MockTransport` must all come from `httpx2`, the maintained fork of `httpx`.

```python
import httpx2
from anthropic import Anthropic

client = Anthropic(http_client=httpx2.Client())
```